A farmers' market association gets a weekly vendor newsletter from an agent on a timer. The organizer wants each issue held to a spending limit, dropped for the long harvest edition and brought back the week after.

Scheduled deployments in Claude Managed Agents fit this. A deployment can carry a budget, and that budget is copied onto each session the deployment fires. A deployment budget can be cleared and re-added, so the developer clears it before the harvest run and adds it back afterwards.

The same toggle is impossible on an individual session. A session budget is create-only, so adding one to a session created without it returns a 400, and its removal is one-way. If one capped issue pauses with `stop_reason: budget_reached`, changing that session's cap keeps it limited, whereas `budget: null` uncaps it permanently.